Custom connectors and Enterprise Managed Auth are two cases in which Claude sets aside what a developer entered in the developer portal for a directory listing with Anthropic-held client credentials. A custom connector that someone adds with the listed server's URL never uses the client secret from the portal. Enterprise Managed Auth, which connects an organization's users without a consent screen, doesn't use the portal's OAuth client for its sign-ins. Registering Claude for those sign-ins follows the Enterprise Managed Auth prerequisites.